**`ocsf_json_enabled` under the docker driver**

`ocsf_json_enabled` is the NVIDIA OpenShell setting under which a supervisor writes its OCSF events as JSON files at `/var/log/openshell-ocsf.*.log`. When the openshell-policy reference (anthropics/claude-quickstarts) ran on OpenShell 0.1.2's docker driver, the setting produced nothing on disk. The supervisor could not create the file on its read-only root, and the workload could not create it either. The openshell-policy audit collector reads the gateway's stream instead.